Settings > General > Computer use, in the Claude Desktop app, is where a Pro or Max user on macOS turns on the beta that lets Claude use apps in the background. One group did not need that step: anyone already using computer use on macOS 15 or later had been switched over when the feature launched on September 2, 2026. The mode that both groups end up with is Background mode.